**`temperature` with `top_p` in one Claude API request**

`temperature` and `top_p` can't appear together in a Claude API request. The pair returns a 400 error on Claude Opus 4.5, Haiku 4.5, Opus 4.6, Sonnet 4.6, Claude 4.7 and later models, and Claude Mythos Preview, even when both hold default values. `top_k` can accompany either one where it is accepted, which is on Opus 4.6, Sonnet 4.6, Opus 4.5 and Haiku 4.5 without thinking, in API version `2023-06-01`. An allowed combination there:

```json
{
  "model": "claude-sonnet-4-6",
  "temperature": 0.5,
  "top_k": 40
}
```